**How to build a sandbox image for a self-hosted Claude Managed Agents server**

A sandbox image is the container image in which a worker runs one session's tools. These steps produce an image of your own.

1. **Install the packages.** Add Git 2.38 or later, `curl`, `jq`, and ripgrep. The worker's `grep` tool does its searching with ripgrep. If the sandbox runs on Kubernetes, add an `nc` that supports `-z`, `-w`, and IPv6, because the sandbox's startup checks call it.

2. **Configure the shell.** Place these lines in the Dockerfile ahead of any `USER` line:

```dockerfile
ENV histchars=
RUN printf '\nset disable-completion on\n' >> /etc/inputrc
ENV INPUTRC=/etc/inputrc TERMINFO=/etc/terminfo HISTFILE=/dev/null
RUN test -r /etc/terminfo/d/dumb
```

3. **Match `TERMINFO` to the base image.** The variable names the directory containing `d/dumb`, a terminal description read by the worker's `bash`. The lines above suit Alpine with `bash` installed. On a different base such as Debian or Ubuntu, use `/lib/terminfo` or `/usr/share/terminfo`, depending on which one has the file. Change the directory in both places: the `TERMINFO` setting and the `RUN test` line. That test fails the build when the file is absent.

4. **Add two scripts from the server's release archive.** Copy `image-build/with-repositories.sh` to `/usr/local/bin/cma-with-repositories`; it clones the repositories of one session. Copy `image-build/with-egress.sh` to `/usr/local/bin/cma-with-egress`; it directs the session's tools to the egress gateway when your server has one. Mark both as executable.

5. **Prefix the worker's command.** Start the worker as `cma-with-egress cma-with-repositories ant beta:worker run ...`, so that both scripts run first. An image that runs the archive's `kubernetes/sandbox/worker.sh` can omit this step, since that script already launches the worker with both prefixes.